The content-strategy skill in Anthropic's Small Business plugin sorts products and ideas under named headings in its 30-day brief. "Hold steady" lists middle performers, whose visibility is maintained without heavy lift. "Reposition or pause" lists slow movers, with discounting, bundling or pausing as the options to consider. "Seasonal opportunities" covers what is coming next month that the owner should position for now. "Recommended offers" proposes a bundle, discount or free-trial strategy based on the data.